**Q: I've worked in model risk for years. Once agents run firm-wide, I assume Anthropic expects them to sit under something like SR 11-7. Correct?**

Correct. For Phase 3 of its roadmap, scaling across the enterprise, Anthropic's financial services guide to building autonomous AI agents says to implement proper governance by aligning with model risk guidelines like SR 11-7. It adds two short instructions: "Document everything. Make decisions auditable." That governance accompanies the phase's main technical step, which is deploying agent networks to enable complex workflows. The guide's examples of such workflows are automated compliance checks and continuous portfolio rebalancing.